Drone imagery for a land-survey firm sits on local disks, so its mapping agent uses Claude Managed Agents with a `self_hosted` environment, where the firm's own worker runs the file and bash tools. The agent now needs elevation data from an API that requires a key, and the developer planned to follow the cloud recipe: a vault credential that shows up as an environment variable.

That recipe is unavailable here, because `environment_variable` vault credentials are not yet supported on self-hosted sandboxes. In this case, and wherever else vault credentials don't fit, the alternative is a custom tool, one that the developer's application runs itself.

The firm's orchestrator already holds the key. It waits for an allowed `agent.custom_tool_use` event, calls the elevation API, and returns the data as `user.custom_tool_result`. The key stays with the orchestrator, and the sandbox never sees it.